A high school drama teacher, Mr. Okafor, has recordings of rehearsals and performances and wants a quick inventory of what a video add-on for Claude includes before he installs it.

The VideoDB plugin in the Claude marketplace comes with six skills and seven commands. The skills are screen-recorder, transcribe-video, vertical-shorts-and-reels, video-clips, video-editor and video-search. Their descriptions mostly say when each applies, such as when a user wants a transcript or a clip of a time range.

The commands are typed with a slash: /clip, /find, /setup, /shorts, /subtitles, /summarize and /transcript. Their usage lines carry the plugin's prefix, as in /videodb:clip or /videodb:transcript. Mr. Okafor could begin with /setup, which connects VideoDB to a project, and then use /find to locate a particular scene in a rehearsal recording.